# Rollout Memo: What Users Notice in Third-Party Claude Desktop v1.21459.0

**To:** Help desk staff
**About:** Interface changes for third-party (3P) deployments in Claude Desktop v1.21459.0, released 2026-07-14

**Chat tab and advanced file analysis.** The release removed the Beta designation from two keys, `chatTabEnabled` and `chatAdvancedFileAnalysisEnabled`, and both features became generally available. Availability did not change. Both remain opt-in, so a user who lacked the Chat tab before the update did not gain it from the update alone.

**Finding plugins.** Organization plugins received an All tab. A user who is unsure which marketplace holds a plugin can browse and search every configured marketplace from there. Each plugin also began to carry a label for its source marketplace, and users can filter on that label when more than one marketplace is configured.

**Missing environments in projects.** The environment picker for projects was changed to respect an organization policy that hides Anthropic-managed environments. If that policy is in force and a user reports that those environments disappeared from the picker, the app is behaving as intended.

**No "What's new" prompt.** Administrators gained the `disableFeatureDiscovery` key, which suppresses feature announcements the user did not ask for. Examples are the nudge shown after an update and tips about new features. Point anyone who wants to read about changes to the release notes, which stay reachable from the menu.